**Monolithic hook configuration**

Monolithic configuration is a hook pattern for Claude Code plugins in which one file, `hooks/hooks.json`, holds all hook definitions, keyed by event name. The scripts sit in `hooks/scripts/`. In outline, with each event's entries elided:

```json
{
  "PreToolUse": [...],
  "PostToolUse": [...],
  "Stop": [...],
  "SessionStart": [...]
}
```

The plugin-structure skill in the plugin-dev plugin (anthropics/claude-plugins-official) recommends this pattern for 5-10 hooks total, simple hook logic and centralized configuration.